# Don't guess the name: spelling traps in the Go, Java, PHP and Ruby MCP helpers

The Anthropic SDKs' client-side MCP helpers convert Model Context Protocol (MCP) types into Claude API types for applications that manage their own MCP connection. The jobs match from language to language, but the names and arguments do not.

**Message or messages.** The prompt converter takes `messages` in Java: `BetaMcp.mcpMessages(messages)`. It takes a single `message` in the other three: `mcp.ToMessage(message)` in Go, `BetaMcp::message($message)` in PHP and `Anthropic::Mcp.message(message)` in Ruby.

**Block, content or contents.** To turn a resource into a content block, Go says `mcp.ResourceToBlock(resource)` and PHP says `BetaMcp::resourceToContent($resource)`. Java and Ruby use a plural name: `BetaMcp.mcpResourceContents(resource)` and `Anthropic::Mcp.resource_to_contents(resource)`.

**File or files.** The upload converter splits the same way. Go has `mcp.ResourceToFile(resource)` and PHP has `BetaMcp::resourceToFile($resource)`, while Java has `BetaMcp.mcpResourceFiles(resource)` and Ruby has `Anthropic::Mcp.resource_to_files(resource)`.

**Tools and their runner.** Go pairs `mcp.NewBetaTools(tools, session)` with `client.Beta.Messages.NewToolRunner()`. Java pairs `BetaMcp.mcpTools(tools, mcpClient)` with `client.beta().messages().toolRunner()`. PHP pairs `BetaMcp::tools($tools, $mcp)` with `$client->beta->messages->toolRunner()`. Ruby's converter is `Anthropic::Mcp.tools(tools, mcp_client)`.

**Where they come from.** Go's helpers are the SDK's `mcp` subpackage, which builds on the MCP Go SDK. PHP's use the official MCP PHP SDK (`mcp/sdk`), and Ruby's use the official `mcp` gem. Java's are in the `anthropic-java-mcp` artifact, which needs Java 17 or later.

```bash
# Go
go get github.com/anthropics/anthropic-sdk-go/v2/mcp

# PHP
composer require "anthropic-ai/sdk" "guzzlehttp/guzzle:^7" "mcp/sdk"

# Ruby
bundle add anthropic mcp
```